At a moving company, the quote-drafting service builds its throttle table by lowercasing each heading it gets back, turning "Claude Opus 5.5" into `claude-opus-5-5`. Calls to `claude-opus-5-6` then find no row.

That heading is `group.display_name` in the Rate Limits API, a display label that might change and that need not name every model in the entry. Membership is recorded in `models`. In an example response from `/v1/organizations/rate_limits`, Claude Opus 5.6 sits under the Claude Opus 5.5 label, and the two models share that entry's limits:

```json
{
  "group": {
    "type": "model_group",
    "id": "rlg_01Hq7YkP3mZ9dTwRx4cVbN2s",
    "display_name": "Claude Opus 5.5"
  },
  "models": ["claude-opus-5-5", "claude-opus-5-6"]
}
```

The table should map every string in `models` to its group, keyed by the `id` inside `group`, which never changes. Reading the endpoint requires Admin API credentials.